**Handover memo: administering our Claude Console organization**

Dana,

You take over the organization on Monday, so here is how the routine work is set up.

Most recurring chores run through the Admin API, which manages members, workspaces, invites and API keys from code. We adopted it so that nobody has to repeat those steps by hand in the Claude Console. Our three jobs are typical ones: onboarding and offboarding people, controlling who has access to each workspace, and auditing API keys.

You came from a company on Claude Enterprise. The Admin API serves Enterprise organizations as well, but the roles you knew there, such as owner and primary owner, belong to a separate set. A Console organization like ours has five organization-level roles: `user`, `claude_code_user`, `developer`, `billing` and `admin`.

The onboarding job has one catch. Inviting a member counts as a sensitive action, and by default a Claude Console organization accepts only an access token with the `org:admin` scope for sensitive actions. A Console Admin API key (the `sk-ant-admin...` kind) won't do for that step. With the token in `ANTHROPIC_AUTH_TOKEN` and `ANTHROPIC_API_KEY` unset, the Python SDK call looks like this:

```python
import anthropic

client = anthropic.Anthropic()

invite = client.organization.invites.create(email="user@example.com", role="developer")

print(f"status: {invite.status}")
```

How the token is obtained depends on who runs the job. At your own terminal, you sign in interactively with `ant auth login` in the `ant` CLI. When the job runs in CI, where no person is present, it mints the token with Workload Identity Federation (WIF), which is the route for any non-interactive workload.

Ravi